Choosing a number of tokens for Claude to spend on thinking is a task that a Claude API developer can skip. There is a mode in which Claude settles the depth of its thinking request by request, so no budget figure exists to adjust. That mode is adaptive thinking, turned on for models that support it by sending:

```
thinking: {type: "adaptive"}
```